**Q: I've been modeling for years, and I figure scaling the base price by the change in discount rate is close enough for a sensitivity grid. Does Anthropic's dcf-model skill allow that?**

It doesn't. The dcf-model skill in Anthropic's financial-services repository marks both of these patterns as wrong for sensitivity tables in a discounted cash flow (DCF) model:

```
// WRONG - Linear approximation
B97: =B88*(1+(0.096-0.116))

// WRONG - Division shortcut
B105: =B88/(1+(E48-0.07))
```

The first assumes a linear relationship, and the second doesn't recalculate the full DCF. The skill's reasoning is that such formulas only apply a simple math adjustment to an existing number. Since the relationships are not linear, the results come out inaccurate. Claude is told to give each cell a formula that reruns the whole DCF for that cell's combination of assumptions.